A cybersecurity training company's new hire has to write the loop that downloads a full day of Claude Code usage and isn't sure what should end it. Responses from the Claude Code Analytics API, an Admin API endpoint, have three top-level fields: `data` (the array of records), `has_more` and `next_page`. The first request may set `limit`. While `has_more` is `true`, the `next_page` value goes into the `page` parameter of the next request, and the loop ends once `has_more` is `false`. In Python with `requests`:

```python
import os, requests

url = "https://api.anthropic.com/v1/organizations/usage_report/claude_code"
headers = {"anthropic-version": "2026-10-21",
           "x-api-key": os.environ["ANTHROPIC_ADMIN_KEY"]}
params = {"starting_at": "2025-09-08", "limit": 500}
records = []
while True:
    body = requests.get(url, headers=headers, params=params).json()
    records += body["data"]
    if not body["has_more"]:
        break
    params["page"] = body["next_page"]
```

The key must be an Admin API credential; keys scoped to a single workspace don't work.